**Displaying your own video in a Vue 3 Zoom Video SDK app**

Putting the local user's video on screen involves both starting it and attaching it, according to the Vue 3 example in the Zoom plugin for Claude. Attaching needs a user ID, which for the local user comes from `getCurrentUserInfo()` on the client. The element that `attachVideo` returns, requested at `VideoQuality.Video_360P`, goes into the container.

```typescript
await stream.value.startVideo();

const currentUser = client.value.getCurrentUserInfo();
const element = await stream.value.attachVideo(
  currentUser.userId,
  VideoQuality.Video_360P
);
videoContainer.value?.appendChild(element);
```

The component's Start Video button triggers this sequence through its `startVideo` function.